Grid, kanban, calendar, gallery and timeline are five visual surfaces that people and agents can share. A listing in the Claude plugin marketplace describes them as multiplayer and says they are combined with structured data in one product. That product is Airtable, and the claim is made in the description of the Airtable plugin for Claude.